**How to help a user disconnect your app from their Claude account**

This guide is for support staff at an app that offers Sign in with Claude, a beta service. A user who approved offline access, which lets your app keep its access, has a sign-in connection: a lasting link that lets your app get new ID tokens without another sign-in. The user can remove it themselves.

1. Ask the user to go to claude.ai and open **Settings > Account**.
2. Have them look under **External apps you signed in to with Claude**.
3. Have them unlink your app from that list.

Tell the user beforehand that unlinking can't be undone. Linking again takes a new sign-in with offline access approved, and that makes a new connection.

This route is also the fallback when you can't find the user's connection ID to unlink them in the Claude Console, or when a revocation request from your app returns an empty `revoked_connection_ids` list and the link might still be active.

**What your app sees afterward.** No message arrives from Anthropic to say that the connection ended. The refresh token stops working at once, and the next refresh attempt fails with `invalid_grant`.

**Reading that error in other tickets.** An unlink is only one explanation for `invalid_grant`. A user who clicked **Log out of all devices** on claude.ai can trigger the same refresh failure in your app. When someone writes in surprised at being signed out, ask about both actions.